**Procurement wants one yes-or-no test for whether a monitoring product can take our Claude traces. I was going to write "must be an Anthropic partner." Correct?**

Change that line to "must accept the OpenTelemetry Protocol (OTLP)." Partner status is the wrong test, because it would reject tools that work. The Claude API and the Anthropic SDK trace Messages API requests, tool uses and Managed Agents sessions with OpenTelemetry, a vendor-neutral standard, and OTLP support decides whether a product can receive those traces.

So a candidate with OTLP ingestion passes whether or not Anthropic lists it. The partners that Anthropic does list, such as Sentry or Honeycomb, are examples of platforms that accept the protocol.